**Organization Admin and the other requirements for customer-held EFS storage**

Organization Admin is the role that you need on Claude Platform to set up a bucket that your customer holds for Enterprise Frontier Safeguards (EFS). The role isn't enough alone. You must have onboarded the customer, and Anthropic must have approved the customer's user profile. Your organization must also have access to EFS. Access to customer-managed keys is one more requirement, and it applies only if you register a key for the customer.